An IT administrator at an architecture firm has been walking from desk to desk, setting up the Claude app by hand on each designer's laptop. She wants one way to hand the same settings to every machine.

Claude Desktop on 3P (third-party) is controlled through managed-configuration keys, named settings such as `inferenceProvider`, which the app shows as "Inference provider". A key can reach the app by three routes. She can set it in an MDM (mobile device management) profile, set it in the local configuration file, or have a bootstrap server return it.

These three routes are the default and do not hold for every key. A label in a key's entry can say otherwise, so she should check each key's entry for such a label before choosing a delivery route for it.